**`advisor_20260301` and `advisor`: enabling the advisor by product**

`advisor_20260301` is the tool type that turns on the advisor tool (beta, header `advisor-tool-2026-03-01`) in the Claude Messages API. The advisor is a higher-intelligence model that the request's executor model consults for guidance. An entry of this type goes in the request's `tools`, shown here in Python:

```python
tools=[
    {
        "type": "advisor_20260301",
        "name": "advisor",
        "model": "claude-opus-5-6",
    }
]
```

Managed Agents is configured another way: `advisor` is set in the agent's `multiagent` block, and no `max_uses` or `max_tokens` options exist there.